Suppose the people who use a product already have Claude accounts, and the developer wants to spare them another password at sign-up or let their own organization pay for usage. Both goals rest on one mechanism: a person approves the product's request with a Claude account. Anthropic offers that mechanism as Claude Platform OAuth, which is currently in beta.